A finance analyst exploring an example agent asks whether it comes with a ready-made tool for working out how long a company's cash will last at its current spending. The example Chief of Staff agent in Anthropic's claude-cookbooks repository has one. Its context file, `claude_agent_sdk/chief_of_staff_agent/CLAUDE.md`, lists a script named `simple_calculation.py` under the heading "Available Scripts".

The file describes the script as a "Quick financial metrics calculator for runway and burn rate analysis." Burn rate is how fast the company spends money, and runway is how long its cash lasts at that rate. The script's location is given as:

```
./scripts/simple_calculation.py
```

It is the only script listed under that heading. The entry also gives the agent the script's usage line, an example call and the fields of its output.